**One of my runs had no active threads when the budget paused it. Will it still announce itself after I top up the budget?**

Yes. In Claude Managed Agents (beta), raising or removing a session's budget makes every dynamic workflow run that the budget paused send `workflow_run.status_running`, including a run with no thread at work. The session then reports `running` again, unless a call is waiting on your client.

There is one case where nothing restarts. If the session reported `budget_reached` but nothing paused at the budget is still waiting (no run, no thread, and no unread notice that a run ended), the update starts nothing. You get a new `session.status_idle` without `budget_reached`. An ending notice held by your interrupt doesn't count as waiting for this purpose.